**How to Run the Feasibility Step of the Claude Code Migration Kit**

These steps cover `prompts/00-feasibility.md` from Anthropic's repository anthropics/code-migration-kit-with-claude-code, the prompt that assesses a language migration and returns a report with a verdict.

1. Run it first. Nothing has to be done beforehand, since the prompt lists no prerequisites and is meant to come before anything else in the kit.

2. Replace its two placeholders: `[target language]` with the language you want to move to, and `[kit path]` with the location of the kit.

3. Read the verdict at the end of the report. It is one of three: migrate now, later, or don't. A "don't" is a valid outcome of a fully sketched plan. Alongside it you should find the single fact that would change the verdict, which must be one the repository can't tell you, and a way to check it in under a day. The report closes by listing what was read and what was run.

4. Choose your models. The report recommends a model tier for each phase with one line of reasoning, but the prompt frames the choice as a decision you make at this gate and not a default. Prompts 01–06, which follow feasibility, take your chosen models as explicit `[model]` parameters.

5. Check the cost log. The prompt appends one timestamped line to `migration/cost-log.tsv`, creating the file with this header if it is absent:

```
step\ttimestamp\twall_clock_min\ttokens\tsubagents\tmodel
```

The row should hold plain tab-separated values without `key=` prefixes. Real values appear where they are available, and `unknown` appears where they are not.